**Q: I'm browsing Anthropic's financial-services repo on GitHub and found something called xlsx-author under the earnings-reviewer plugin. What is it for?**

The xlsx-author skill lets Claude produce an Excel workbook as a `.xlsx` file on disk, without driving a live Excel workbook. It ships inside the earnings-reviewer agent plugin in the anthropics/financial-services repository, at `plugins/agent-plugins/earnings-reviewer/skills/xlsx-author/SKILL.md`. Its intended setting is a managed-agent session in which no Office app is open, a way of running that the skill calls "headless." With no spreadsheet window to edit, the agent builds the workbook with a script and hands back a saved file. The skill's own description reads: "Produce a .xlsx file on disk (headless) instead of driving a live Excel workbook — for managed-agent sessions with no open Office app."